A library-catalog assistant started out on Microsoft Foundry (hosted on Anthropic), where early calls tagged with a library's identifier failed with `400` until the organization link was confirmed. The developer came away believing that Claude platforms always verify such tags. Now the product is adding Amazon Bedrock and Claude Models on Google Cloud (Google managed), and he plans to let errors catch wrong identifiers.

The tag is a user profile ID, which names the end customer behind a request, and checking differs by platform. Some platforms check the ID on every request. Amazon Bedrock and Google Cloud (Google managed) reject a malformed ID with a `400` (Bedrock on requests that can carry one), but they can return success without confirming that the ID matches one of your user profiles. For those two, his code must send only IDs of profiles he created, from accounts and projects he linked.